**Q: New admin here. What does Claude remember in a channel shared with another company, and can their people edit it?**

In a Slack Connect channel, which is Slack's name for a channel shared with another company, Claude Tag's only memory is that channel's own notes. It can't read workspace notes there, and it can't save to them.

The other company's people can affect the channel's notes. Claude reads and changes them at the request of anyone it answers in the channel, whichever company the person belongs to. Treat the notes as available to the other company, and check the channel's memory files before you turn Claude on in such a channel or share a channel where it's already on.